Within the Compliance API, `read:compliance_org_data` governs access to effective settings and to organization metadata: names, types, roles and groups. The scope has a second effect in Claude Enterprise organizations. For as long as the Compliance API is on, it grants every `GET` endpoint of the Plugins API, so a Compliance Access Key can list plugins and download their files without being paired with another key. Marketplace validation and all plugin writes remain unavailable to `read:compliance_org_data`.